**Q: How much work does SEP-2243 mean for an existing MCP client over Streamable HTTP?**

For the standard headers, little. SEP-2243 (a Model Context Protocol proposal created 2026-02-04, now Final) requires existing clients and SDKs to send them when using the MCP version that introduces them. They mirror fields from the JSON-RPC body of POST requests. `Mcp-Method` copies `method` on all requests and notifications. `Mcp-Name` copies `params.name` or `params.uri` on `tools/call`, `resources/read` and `prompts/get` requests. A call to a tool named `foo` carries:

```http
Mcp-Method: tools/call
Mcp-Name: foo
```

That is one or two new headers per message, next to ones that clients already send, such as `Mcp-Protocol-Version`. The current MCP specification has the authoritative requirements.